Assets must equal Liabilities plus Equity in each period of a completed three-statement model, and this ranks as the primary test of the Balance Sheet. Further tests compare balance sheet cash with ending cash on the Cash Flow Statement, tie working capital accounts and debt balances to their schedules where those apply, and review signs so that assets and most liabilities are positive. Claude receives these Balance Sheet quality checks from Step 4 of the 3-statement-model skill in Anthropic's model-builder plugin.